With the `output-300k-2026-03-24` beta header, the Message Batches API supports up to 300k output tokens on these Claude models:

- Opus: Claude Opus 5.5, Claude Opus 5, Claude Opus 4.8, Claude Opus 4.7 and Claude Opus 4.6
- Sonnet: Claude Sonnet 5.5, Claude Sonnet 5 and Claude Sonnet 4.6
- Haiku: Claude Haiku 5.5

The feature is in beta, and the higher limit applies to batch requests, separately from each model's synchronous Messages API limit.